A freight company's Java backend has already uploaded a shipment log to Claude Platform. The team wants its Claude Managed Agents agent to find that log at a known location from the moment work begins.

Managed Agents covers this with a file resource, an uploaded file mounted in a session. In the Anthropic Java SDK (beta client), the resource is added while the session is being created. `BetaManagedAgentsFileResourceParams`, in `com.anthropic.models.beta.sessions`, takes the uploaded file's ID and the path at which to mount it:

```java
var session = client.beta().sessions().create(SessionCreateParams.builder()
    .agent(agent.id())
    .environmentId(environment.id())
    .asyncTools(BetaManagedAgentsSessionAsyncToolsEnabledParams.builder().build())
    .addResource(BetaManagedAgentsFileResourceParams.builder()
        .fileId(file.id())
        .mountPath("/data.csv")
        .build())
    .build());
```

Here `agent` and `environment` were created beforehand, and `file` is the object returned by `client.beta().files().upload(...)`. The log is mounted at `/data.csv`.